**An empty key variable versus a restricted key**

Two deployments of the same app call the beta Claude Managed Agents API and both are refused. In the first, no API key was sent at all; a missing key, like an invalid one, produces status 401 with the error type `authentication_error`. In the second, the key lacks permission for the operation being attempted, which produces status 403 with the error type `permission_error`.